**TRES Finance ACCOUNTS and GENERAL reports**

ACCOUNTS and GENERAL are two `entitiesType` categories in the TRES Finance report catalog of the tres-report-create skill, and each holds three reports. The ACCOUNTS reports are Organization Wallets (`exportFormat` INTERNAL_ACCOUNTS), Contacts (CONTACTS) and Third Party Addresses (THIRD_PARTY_ADDRESSES). The GENERAL reports are Chart of Account (CHART_OF_ACCOUNT), ERP Rules (ERP_RULES) and Connected Custodians (CONNECTED_CUSTODIANS). Exports in both categories are triggered with the `internalAccount` query.